The remote session list in the Compliance API, available only to Claude Enterprise organizations, enumerates sessions that run in the cloud in Anthropic-managed environments. Among the entries it returns are cloud runs of Cowork scheduled tasks. This coverage extends to tasks that users create in the unified Claude experience, so runs of those tasks appear in the same list.